A quality engineer is trying to reproduce a bug in a Claude plugin and needs the precise files of one release, because her local copy has been edited since. The Claude API's beta Download Plugin Version Archive endpoint returns one version's `.zip` archive exactly as stored:

```
GET /v1/organizations/plugins/{plugin_id}/versions/{version}/content
```

She identifies the Plugin with `{plugin_id}` and the release with `{version}`, and the archive she receives is the stored one, which makes it suitable for comparing against her own files. The plugin in question sits in a colleague's personal plugin marketplace, so one more point applies to her: downloads of Plugins from members' personal plugin marketplaces can be recorded on the Compliance API activity feed.